A subscriber asks a streaming service's Claude-based chat how to cancel, then asks it for a short essay on film history. If the chat answers the first question from the service's help content and turns down the essay, as it does anything outside that content, Claude Platform counts it as non-promptable. If it writes the essay, or would write code when asked, the support assistant is promptable. The classification follows what end customers can do.